**Picking a language so users need no extra runtime**

Users of a Claude Desktop extension are spared a separate runtime install when the server is written for the runtime that Claude Desktop already includes on macOS and Windows. That same choice offers the best compatibility and reliability with Claude Desktop, along with extensive MCP SDK support. For these reasons, the strong recommendation when writing the stdio MCP server for an MCP Bundle (MCPB) is Node.js.